Windsor Pipeline is the connector included in Windsor.ai for CRM & Pipeline, a plugin in the Claude marketplace. It connects to `mcp.windsor.ai`. The plugin it belongs to links a user's CRM, ad accounts and Google Analytics 4 to Claude through Windsor.ai, so that the user can see which campaigns their deals came from.